**Finding where causal reasoning is weak**

A link with no evidence is where an explanation is actually weak, and one For and one Against line for an entire candidate would not show which link that is. Evidence is therefore attached link by link. In the chain running from material lot variation to hardness above nominal, then tool wear accelerated, then dimension drift, each link gets its own For and Against entries that cite the source record, and any link with an empty For is called the chain's weak point. This format, chains in place of labels, is Step 3 of the root-cause-capa skill in Anthropic's Claude for Manufacturing plugin.